**Porting guide: the claim-and-process loop in Python, TypeScript and Go**

Webhook-triggered self-hosted workers for Claude Managed Agents (beta; Claude API and Claude Platform on AWS) are supported by the Python, TypeScript and Go SDKs. A team moving the handler between these languages has to preserve one loop: after `session.status_run_started` fires, drain the environment's work queue and process each work item that was claimed.

The Python version iterates a poller with `async for`:

```python
async for work in client.beta.environments.work.poller(
    environment_id=environment_id,
    environment_key=environment_key,
    block_ms=None,
    reclaim_older_than_ms=2000,
    drain=True,
    auto_stop=False,
):
    await client.beta.environments.work.worker(workdir="/workspace").handle_item(
        work_id=work.id,
        environment_id=environment_id,
        session_id=work.data.id,
        environment_key=environment_key,
        work_secret=work.secret,
    )
```

Three arguments change on every pass because they come from the yielded item. The item's own ID, `work.id`, fills `work_id`. The session's ID sits one level down, at `work.data.id`, and fills `session_id`. `work.secret` fills `work_secret`.

These names differ by language:

| Python | TypeScript | Go |
| --- | --- | --- |
| `handle_item()` | `handleItem()` | `HandleItem()` |
| `work_secret` | `workSecret` | `WorkSecret` |

In every spelling the method does the same job for a single item. It fetches the skills, executes the tool calls, sends the results back, and returns to the caller.

Keep the secret when you port. The per-session secret is what allows a worker to mount the session's memory stores. Code copied from an always-on worker won't mention it, since `run()` (`Run()` in Go) has the secret already. Here the handler claims items on its own, so forwarding the secret is the handler's responsibility.